# Memo to a new teammate: our market-research agent on Claude Sonnet 5

Welcome. You are inheriting an agent that answers market questions with web search tools over long, multistep runs. Here is what to know about the model before you edit its prompts.

Start from the baseline. Claude Sonnet 5 calls tools and checks its own results in self-verification loops more readily than Claude Sonnet 4.6 did. Adaptive thinking is on by default on Claude Sonnet 5, and we leave it on. If you ever pass `thinking: {type: "disabled"}`, expect the model to be less inclined to use tools or to consider a search, and add a direct nudge to the system prompt.

Should the agent search too little, you have two levers. One is effort, the parameter that trades intelligence against token spend. At `high` or `xhigh`, Claude Sonnet 5 shows substantially more tool usage in agentic search and coding. The other is the prompt: tell the model when to use its tools and how to use them properly. For search, give the reason as well as the method:

```text
Prices and product lineups change often, so search the web before answering questions about them. Run one search per company and base the answer on the results.
```

You will notice that our prompt has no line such as "After every 3 tool calls, summarize progress." We tried removing it, because Claude Sonnet 5 already sends users regular, higher-quality updates across long agentic traces. If analysts tell you that the updates have the wrong length or content, spell out the update they want and include a sample:

```text
Keep each progress update to one sentence. Example: "Finished pricing for two of five vendors; checking the third now."
```